A security analyst at a manufacturer turned Auto mode off for everyone by setting `autoModeEnabled` to `false`, then found that requests from the Claude tab still described sessions to the provider. The company runs Claude Desktop on 3P with Amazon Bedrock Mantle.

This is expected in Claude Desktop 19.39161.1 or later. A Claude tab session in **Manual** mode asks the inference provider to review Claude's shell commands and the sub-agents that Claude starts, even with Auto mode disallowed. Scheduled task runs count, as do chats with advanced file analysis on. Each request of such a session includes details such as folder paths and a user name. No Claude Desktop setting switches the review off.

On the Claude 3 models (including 3.5 and 3.7), Claude Opus 4 and 4.1, and Claude Sonnet 4 and 4.5, the main conversation doesn't ask for this review.